**Running several agents together on Amazon Bedrock**

If your design has multiple agents working together and you plan to run it with the Claude Managed Agents beta on Amazon Bedrock, your options are narrower than the general multiagent orchestration instructions suggest. Advisors can't be used there. The `multiagent_20261001` type can't be used either. One multiagent type remains supported on Amazon Bedrock, and its name is `coordinator`.